An Admin at a software company on a seat-based Enterprise plan keeps getting hallway requests from developers who ran out of Claude usage and say they already asked for more. He wants one list to work from.

Those requests for usage credits or a higher seat tier collect in Organization settings > Usage, where Admins and Owners can handle them. Clicking "Review requests" opens a window that shows each person who asked, the seat they currently hold, and when they made the request. To approve one, he clicks "Increase limit" beside it. He does not need to check the page constantly, because Admins and higher roles also get a daily email listing every request still outstanding in the organization.